A translation bureau's monitoring script notices that a project lead is close to her Claude Enterprise cap, three days before a delivery. So far the script only logs a warning, and the developer wants it to do something before she is blocked.

There are three ways to act, two of them through the Spend Limits API:

- Raise the cap with `POST /v1/organizations/spend_limits`, which sets a per-user override.
- Approve her pending increase request, if she has one, with `POST /v1/organizations/spend_limit_increase_requests/{id}/approve` and a new `amount`.
- Contact her.

Raising the cap in the Python SDK, here to $750 because amounts are in minor units:

```python
client = anthropic.Anthropic()

spend_limit = client.beta.organization.spend_limits.set(
    scope={"type": "user", "user_id": "user_01AbCdEfGh"}, amount="75000"
)
```

Both `POST` calls require an Enterprise Admin API key with `write:spend_limits`. The API is for Claude Enterprise organizations only.